# How Claude Code machines became gateway sessions in September 2026

A Claude apps gateway is a service that an organization's Claude Code clients sign in to with `/login` and receive managed settings from. Two releases in early September 2026 tightened how an administrator ties a machine to one.

Claude Code 2.1.261 (September 4, 2026) dealt with machines whose managed settings pin `forceLoginMethod: "gateway"`. From that version, such a machine ignored an API key or claude.ai login left over from earlier use and asked for `/login`. Sessions on Bedrock, Vertex AI and Foundry were unaffected. Version 2.1.265 (September 8, 2026) gave the `forceLoginGatewayUrl` managed setting similar behavior: a machine that had it became a gateway session from startup, and a leftover claude.ai login or API key was not used.

Failures to load the organization's policy also became easier to read in 2.1.261. Both `/status` and `claude doctor` gained an "Organization policy" line giving the reason the policy could not be loaded, for example a proxy that does not pass the endpoint through. When the gateway answered the managed settings load with a 403, at startup or after `/login`, the message began saying that Claude Code may not be enabled for the organization. Earlier versions advised signing in again.

Telemetry routing changed in 2.1.265. If the gateway's managed settings named a collector in `OTEL_EXPORTER_OTLP_ENDPOINT`, gateway sessions exported OpenTelemetry straight to it and skipped the gateway's relay. Sessions with no named collector kept using the relay. That release also put `user.email` and `user.groups` into the telemetry that Claude Desktop and Cowork send through a gateway, which terminal sessions already included.